**Question:** I bookmarked docs.claude.com ages ago and now I end up on a different site. Did something break, or where do the Claude developer docs live now?

**Answer:** Nothing broke. Anthropic launched a new documentation platform on November 19, 2025, at platform.claude.com/docs. The earlier site, docs.claude.com, redirects to that location, which explains why your bookmark lands somewhere else. The move put the documentation side by side with the Claude Console, which is hosted at platform.claude.com, so developers get the docs and the Console as one unified experience. For new bookmarks or links in a team wiki, use `https://platform.claude.com/docs` directly.